**Matching a Claude API error to the Ruby SDK version that added it**

Error-handling code in Ruby can be checked against the Anthropic Ruby SDK release where each code first appeared. Message creation gained an error on 2026-12-21 in 2.24.0, named `cmek_not_approved`. A schema compilation rate limit error and two organization-level errors arrived on 2026-12-18 in 2.23.0: `schema_compilation_rate_limit_exceeded`, `organization_mcp_servers_disabled` and `organization_media_urls_disabled`. The error for an invalid MCP server name, `mcp_server_name_invalid`, dates from 2.21.0 on 2026-12-14.